# Worked Example: The Flow-Down Test on a SaaS Contract

Suppose a lawyer gives a document assistant's AI addendum to the `vendor-ai-review` skill, from the `ai-governance-legal` plugin in Anthropic's claude-for-legal repository. The addendum promises no training on customer data.

The skill first has Claude ask what the tool uses under the hood, whether it is built on a cloud AI service, whether it calls a model provider directly or through a gateway, and whether it uses a hosted knowledge base. Say a third-party model provider turns up. Claude is to review terms at that layer too, and to run a four-step test of whether the promise flows down to the provider.

**Search.** Claude looks for "subprocessor obligations no less protective than," "flow-down of data commitments," "back-to-back terms," "Provider shall ensure that its subprocessors are bound by," and "equivalent obligations."

**If found,** the language is quoted, checked against the training term specifically, and flagged for who can enforce it: the customer or only the intermediate vendor.

**If missing,** the skill's template redline applies:

> "Add to §[X]: Provider shall ensure that any third-party model providers, infrastructure providers, or subprocessors used in delivering the Services are bound by obligations with respect to [Customer Data / AI training / data retention / confidentiality] no less protective than those set forth in this Agreement, and shall be responsible for any breach of this Agreement caused by such third parties."

**Rate the gap.** Training-on-data or liability with no flow-down is 🔴, so a missing clause here earns 🔴. Partial flow-down or a less sensitive term would be 🟡.

The same test applies to flagged data retention, subprocessor change and liability terms. In the skill's words, "Escalate and check upstream" is where compliance dies.